**Zero data retention and HIPAA: the same answer for compaction?**

*I've been assuming that a Claude feature eligible for zero data retention is HIPAA eligible too. Does that hold for compaction at a token threshold?*

It doesn't; the two statuses differ here. Threshold compaction, where the API summarizes older context automatically once a conversation reaches a token trigger, is eligible for zero data retention, with restrictions that apply to Covered Models. It is not HIPAA eligible. Server-side compaction results are returned and round-tripped statelessly through the API response, and these data handling terms cover `/v1/messages` requests that use `context_management`.

Keep the release stage in mind as well: the feature is in beta, and only select models support it.